More than two years into running self-hosted Claude Managed Agents on Kubernetes, a crossword publisher's engineer has to replace the egress gateway's certificate, which is valid for 825 days. Renew only while no session runs. Repeat the whole installation step that creates the certificate authority and the gateway key. Both are made anew, so the deleted `egress-ca.key` isn't needed. The single change is the ending on the four `kubectl create` lines:

```bash
(umask 077 && openssl req -x509 -newkey ec -pkeyopt ec_paramgen_curve:P-384 -pkeyopt ec_param_enc:named_curve -nodes -days 825 \
  -subj "/CN=cma-server egress gateway" \
  -addext "basicConstraints=critical,CA:TRUE,pathlen:0" \
  -addext "keyUsage=critical,keyCertSign,cRLSign" \
  -addext "subjectKeyIdentifier=hash" \
  -keyout egress-ca.key -out egress-ca.crt)
kubectl -n cma create secret tls cma-egress-ca --cert=egress-ca.crt --key=egress-ca.key --dry-run=client -o yaml | kubectl apply -f -
kubectl -n cma-server create configmap cma-egress-ca --from-file=ca.crt=egress-ca.crt --dry-run=client -o yaml | kubectl apply -f -
GATEWAY_KEY=$(openssl rand -hex 32)
printf %s "$GATEWAY_KEY" | kubectl -n cma create secret generic cma-egress-gateway-key --from-file=gateway-key=/dev/stdin --dry-run=client -o yaml | kubectl apply -f -
printf %s "$GATEWAY_KEY" | kubectl -n cma-server create secret generic cma-egress-gateway-key --from-file=gateway-key=/dev/stdin --dry-run=client -o yaml | kubectl apply -f -
unset GATEWAY_KEY
```

Delete the new `egress-ca.key` afterward, because its holder can impersonate any website to the sandboxes. Then restart the servers and the gateway.